**Q: I've been sending my MCP server's logs with `notifications/message` because I thought that was the recommended way. Where should they go now?**

That notification belongs to the Logging feature of the Model Context Protocol (MCP), which SEP-2577 (created 2026-04-14) deprecated along with the `logging/setLevel` request. SEP-2577 names two standard mechanisms to use instead. If your server runs over a stdio transport, write logs to stderr. If you need structured observability, use OpenTelemetry.

SEP-2577 describes both as mature, widely adopted and better suited to logging than an application-protocol channel such as MCP's own log messages. Your existing `notifications/message` calls keep working during the deprecation period, since wire-level behavior is unchanged, which leaves time to move before the feature's eventual removal.